Leila, a developer reading how a small-business assistant handles design jobs, assumes that a job reporting success can go straight to the client. She asks whether that signal is enough.

It is not, according to the gotchas file of the social-content-engine skill in Anthropic's small-business plugin. A Canva autofill job, which fills a template with supplied text and images, returns `status: success` when Canva accepted the request and produced a design. That status says nothing about whether the design holds the right images. If an `asset_id`, the identifier of an uploaded image, was empty, stale or wrong-typed, the job still returns `status: success` and the design renders default placeholder graphics. In the file's bad example, the status and `result.design.id` both check out, yet the owner finds stock landscapes in 3 of 4 designs. The only way to know is to look at the rendered output.